**Remote Control disconnected: `OAuth token refresh failed`**

```text
Remote Control disconnected — OAuth token refresh failed — run /login to re-authenticate
```

This Claude Code message means that claude.ai rejected your saved login token while Claude Code was reconnecting Remote Control, and that refreshing the token produced no new one. Claude Code also reports `OAuth token refresh failed` when the login service is still not answering as the connection's credential expires. Run `/login` to sign in again, then `/remote-control` to reconnect. The local session keeps running in the meantime.